**Rolling out Claude Desktop 19.28495.1 with a doubtful private certificate**

Updating a single device ahead of the others shows whether a questionable private root or intermediate certificate breaks sessions in Claude Desktop 19.28495.1 or later on 3P (third-party inference). A certificate is questionable when `openssl x509 -in corp-ca.pem -noout -text` prints no `CA:TRUE`, or prints an extended key usage that lacks `TLS Web Server Authentication`. Should sessions on that device fail, order matters: the reissued certificate goes in first, wherever the old one sits (devices, proxy or gateway), and the old copies come out afterward. The failure to watch for is `INVALID_PURPOSE`.